**How to give a Claude Managed Agents session an OAuth credential for an MCP server**

This procedure stores an OAuth token in a vault, the Managed Agents credential store, so that an agent can call a hosted MCP server such as Notion's. The SDK methods live under the beta namespace, `client.beta.vaults`.

**1. Obtain the tokens.** The way to get the first access token and refresh token differs from one MCP server to another, so follow that server's own documentation.

**2. Create a vault** with `client.beta.vaults.create(...)`. You can make one vault per tenant or user, or a single shared vault, depending on how your application is organized.

**3. Add the credential** with `client.beta.vaults.credentials.create(...)`. MCP credentials are keyed by the MCP server URL, while environment-variable credentials are keyed by `secret_name`. An MCP OAuth credential looks like this:

```json
{
  "display_name": "Notion (workspace-foo)",
  "auth": {
    "type": "mcp_oauth",
    "mcp_server_url": "https://mcp.notion.com/mcp",
    "access_token": "<current access token>",
    "expires_at": "2026-04-02T14:00:00Z",
    "refresh": {
      "refresh_token": "<refresh token>",
      "client_id": "<your OAuth client_id>",
      "token_endpoint": "https://api.notion.com/v1/oauth/token",
      "token_endpoint_auth": { "type": "none" }
    }
  }
}
```

**4. Attach the vault** when you create the session by passing `vault_ids: ["vlt_..."]`.

From that point Anthropic does the runtime work. It refreshes the OAuth token before expiry by using `refresh.token_endpoint`, and it supplies the secret when it is needed. Each MCP tool call is routed through an Anthropic-side proxy that retrieves the credential from the vault and attaches it to the outgoing request, so the token is never placed in the session's sandbox.